Checking an AI policy for drift requires knowing what the policy commits to, which use cases are approved, conditional or never allowed, and where the outputs folder and policy document are and when the last sweep ran. In the ai-governance-legal plugin these live under `## AI policy commitments`, `## Use case registry` and `## Outputs` in one config file, `~/.claude/plugins/config/claude-for-legal/ai-governance-legal/CLAUDE.md`. The commitments are extracted from the published policy. Reading those three sections is how the policy-monitor skill in Anthropic's claude-for-legal repository loads its state.